`user.define_outcome` doubles as the kickoff for a Claude Managed Agents (beta) session. The agent begins working as soon as it receives the event, and the event's `description` string is the task it works toward. Do not add a `user.message` to get things moving. One exception exists: an outcome worded too generally to carry the needed input, such as "fixes the reported bug", needs the report itself. In that case send the `user.message` first and the outcome second, in one `initial_events` array.